Workspace roles on Claude Platform set what a member can do in a given workspace, and a member's role can differ from one workspace to the next. Workspace User allows playground use only. Workspace Developer allows creating and managing API keys and using the API. Workspace Limited Developer allows the same, with some limits in the Claude Console. Workspace Admin manages workspace settings and members. Workspace Billing views the workspace's billing information.